**`GET` through `OPTIONS`: the seven Claude Tag method values**

`GET`, `HEAD`, `POST`, `PUT`, `PATCH`, `DELETE` and `OPTIONS` are the values that `methods` takes in a domain entry of the Claude Tag API (beta, Claude Enterprise only). A block entry, the kind that stops requests, blocks only the methods it lists. Even a list of all seven doesn't block another method, such as `PROPFIND`. Setting `methods` to `null` blocks every method:

```json
{
  "match": {"hosts": ["example.com"], "methods": null},
  "action": {"type": "block"}
}
```